Architecture Clarity, worth up to 20 points in the claude-md-improver skill's rubric for CLAUDE.md files, rewards a clear codebase map. The top score asks for key directories explained, module relationships documented, entry points identified and data flow described where relevant. Lower levels are 15 for a good structure overview with minor gaps, 10 for a basic directory listing only, 5 for vague or incomplete information, and 0 for no architecture information. The skill ships in the CLAUDE.md Management plugin.